**Q: I'd expect a team like CodeRabbit to pick between Haiku, Sonnet and Opus by measuring results instead of going on instinct. Is that how they do it?**

It is, according to David Loker, CodeRabbit's VP of AI. He said that evaluation results decide how CodeRabbit's planning system routes work among the Claude model tiers. "If Haiku does as well as Sonnet on a given task, we use Haiku," he told Anthropic for its May 27, 2026 article. The rule also runs the other way: when the evaluation harness, the team's system for scoring plans, shows that plan quality improves when Opus gets more room, the team gives Opus more room. He summed it up as "We don't guess."